The Noibu plugin for Claude is presented in its marketplace listing as a tool that goes beyond analysis. The listing names three things ecommerce users can do with it: surface what is costing them revenue, take action across their stack, and build workflows that automate work end-to-end. These are the listing's own claims about the plugin.